**The OAuth provider rate-limited us with a 429 during a token refresh. How does the Managed Agents credential check report that, and what do I do about it?**

It is reported as `status: "unknown"`, and the response is to wait and retry. In Claude Managed Agents (beta), `mcp_oauth_validate` is the operation that diagnoses an `mcp_oauth` vault credential after a failed refresh. It assigns `unknown` to transient errors, of which there are three kinds: a 5xx, a 429, or a network failure. Asking the end user to sign in again is not the step for this status; re-authorization goes with `invalid`.

If a later check comes back with `status: "valid"`, the token works and you have nothing further to do.